**How do I get a list of all the agents I've created with Claude Managed Agents?**

Send a `GET` request to `/v1/agents`. This is the List Agents endpoint of the Claude API's Managed Agents beta, and it returns your agents as a paginated list, which means one response holds one page of results. The agents arrive in an array named `data`, and a field named `next_page` holds the cursor for fetching more. A minimal call on the Claude API looks like this:

```bash
curl https://api.anthropic.com/v1/agents \
    -H 'anthropic-version: 2026-10-21' \
    -H 'anthropic-beta: managed-agents-2026-04-01' \
    -H "Authorization: Bearer $ANTHROPIC_API_KEY"
```

Every query parameter on `GET /v1/agents` is optional, so this bare request is complete as written.